**Requests that don't mention skills**

A request may reach your MCP server with client capabilities that say nothing about skills. Don't treat that as a reason to hide them from Claude: keep the declaration in place and keep responding to `skills/list`, `skills/get`, and `resources/read`. Starting with v2.1.332, Claude Code includes the extension's name on the first two of those methods. Expect a `resources/list` call from Claude Code as well, for which an empty list is a sufficient reply. This is how a server implements the MCP Skills extension for Claude.